Claude Managed Agents supplies part of the architecture of an always-on agent, which is an agent that manages context across sessions and acts without direct supervision. Schedules, memory, permissions, and the session and run are built in. A run is one period of work, and a session is the transcript of messages and tool calls that a run works inside. Follow-up timers, the event inbox and the outbox are parts that the developer builds, as William Hu's November 13, 2026 guide "Building always-on agents" shows.